`/ship` in Claude Code doesn't push for you on gitlab.com, bitbucket.org, or Azure DevOps in any of these cases:

- You use a Claude API key.
- You use a cloud provider such as Amazon Bedrock.
- You use a Claude apps gateway.
- You are in a HIPAA-ready organization.

Any one of the four is enough for this limit to apply on those hosts.